# Design note: the root picker in an MCP client

**Context.** Our editor is a Model Context Protocol (MCP) client on protocol version `2026-07-28`. It already supports Roots, the feature for telling servers which directories and files are relevant. Roots is deprecated as of that version, and this note covers the behavior we keep until we migrate.

**Interface.** MCP prescribes no user interaction model for roots. We follow the typical pattern of workspace configuration: a project picker for directories and files, combined with automatic detection from version control systems or project files.

**Recommended behavior (SHOULD).** The editor asks for the user's consent before a server sees any root. It offers a clear screen for managing roots, checks that a root is accessible before exposing it, and monitors for changes to roots.

**Required behavior (MUST).** Only roots with appropriate permissions are exposed. All root URIs are validated against path traversal, proper access controls are in place, and root accessibility is monitored.

**Answering a server.** When a server asks with `roots/list`, the editor retries its request and places the approved roots inside `inputResponses`:

```json
{
  "roots": [
    {
      "uri": "file:///home/user/projects/myproject",
      "name": "My Project"
    }
  ]
}
```

**Failure path.** The server's request arrives in an `InputRequiredResult`, the result type that asks a client for more input. With that pattern the server is not waiting for a response. If building the list fails, the editor therefore has no need to replay the initial call with an error message.